An escape room venue orders its Saturday bookings by group size and reset time. The developer's only success check is whether the reply loads as JSON, and a few replies pass it despite having run out of token room.

The app uses Claude Sonnet 5.5 on the Claude API with structured outputs, which make the response text JSON matching a schema. At `low` and `medium` effort, the levels with less thinking, the model occasionally keeps thinking until it reaches `max_tokens`, the request's token limit. At `high` effort and above, this almost never occurs.

The check should read `stop_reason`. Any response where it equals `"max_tokens"` counts as failed, even if the text holds valid JSON, and the request should be retried. In Python:

```python
def should_retry(stop_reason):
    return stop_reason == "max_tokens"
```